While preparing a rebrand for a travel booking site, Olumide lists the basic visual values that the team must agree on. He has colors and fonts written down and suspects that he is forgetting several other kinds.

The design-system skill in Anthropic's Design plugin calls these values design tokens, the atomic values that define a visual language, and it lists six categories:

- Colors: brand, semantic, neutral
- Typography: scale, weights, line heights
- Spacing: scale, component padding
- Borders: radius, width
- Shadows: elevation levels
- Motion: durations, easings

Checking his notes against this list, Olumide finds four categories missing. He still needs a spacing scale with component padding, border radius and width, elevation levels for shadows, and durations and easings for motion.